On Monday, every developer at Lucia's insurance software firm finds that Claude Code quits at launch with an error naming a file. Lucia is puzzled, because a second, valid policy is also deployed.

Claude Code refuses to start when a managed settings file, drop-in file, MDM plist, or HKLM registry value is present but can't be parsed as a JSON object. A valid policy from another admin source doesn't prevent this. The triggers differ by source:

* **Managed settings or drop-in file**: invalid JSON, or a top level that isn't an object
* **MDM plist**: macOS's `plutil` reports it malformed, or the converted content isn't a JSON object
* **HKLM registry**: the `Settings` value isn't a string, is empty, or holds no JSON object

Lucia opens the file named in the error, finds a missing closing brace, and redeploys it.